**Q: I'm new to evals. In the Claude Cookbook's RAG notebook, what decides whether an answer is right, and what does the grading output look like?**

An LLM judge decides, meaning a model acting as the grader. In the July 2024 Claude Cookbook guide "Retrieval augmented generation", the end-to-end evaluation has the judge compare each Generated Answer (the RAG pipeline's output) with the Correct Answer (the reference). The recorded run used Claude 3.5 Sonnet as judge.

The judge puts its reasoning in `<explanation>` tags and its verdict in `<is_correct>` tags, as `true` or `false`. Both sit inside `<content>` tags. One verdict from the recorded run:

```xml
<content>
<explanation>The Generated Answer is exactly identical to the Correct Answer, stating that Anthropic's IPv6 address range is 2607:6bc0::/48. There are no differences in wording or substance, and all critical information is present.</explanation>
<is_correct>true</is_correct>
</content>
```